**How an agent VM without a network interface reaches outside services**

A Claude Code or Agent SDK agent isolated with Firecracker, a lightweight microVM technology, runs in a VM that is given no external network interface. Its requests still get out, but only by way of a proxy on the host, which applies allowlists, adds credentials, and then forwards them. The link carrying every bit of that traffic from the VM to the host proxy is virtual sockets, known as `vsock`.